Time to first token, shortened to TTFT, is an important indicator of how responsive a language model such as Claude is. The metric covers the time from the model receiving a prompt to the model generating the first token of its output, a token being the smallest individual unit of a language model. It is particularly relevant for chatbots, interactive applications, and real-time systems, where users expect quick initial feedback.